**Where the daily-brief agent's behavior and its schedule are defined**

Someone adjusting Anthropic's daily-brief quickstart, a scheduled Slack briefing agent built on Claude Managed Agents (repository anthropics/claude-quickstarts), has two Markdown files to choose between. Changes to the run steps belong in the body of `agents/daily-brief/agent.md`, while a different model or tool list goes in that file's frontmatter header. The schedule, the time zone, the budget, the credential vault, the memory stores and the first message (written as the body) all live in `agents/daily-brief/deployment.md`.